**`.claude/skills` read-through in worktree sessions**

The `.claude/skills` directory holds a project's skills in Claude Code. A worktree is a fresh checkout, so this directory can be missing from its root, for example when it is gitignored. In that case Claude Code loads the main checkout's project skills in the worktree session. When the worktree does have its own `.claude/skills` directory, only that copy loads. The directories `.claude/agents` and `.claude/commands` get the same read-through. For skills, it requires Claude Code v2.1.277 or later.